**Q: Am I remembering correctly that the ticket-analyzer example agent ranks tickets by impact relative to effort, as its last step?**

That's correct. The `ticket-analyzer` agent, from the `engineering-workflow` template in Anthropic's create-cowork-plugin skill, tells Claude to follow a five-step analysis process, and ranking by impact-to-effort ratio is step five. Claude is first told to read all ticket descriptions, then to categorize each one by type, estimate effort based on scope, and map dependencies. The ranking comes after those four steps. The prompt in `agents/ticket-analyzer.md` states it as a numbered list:

```markdown
**Analysis Process:**

1. Read all ticket descriptions
2. Categorize each by type
3. Estimate effort based on scope
4. Map dependencies
5. Rank by impact-to-effort ratio
```